**Q: If I make a typo in a number format or a table header, openpyxl will tidy it up on save, won't it?**

It won't. Anthropic's xlsx skill warns that nothing mends a malformed workbook: such mistakes are saved exactly as written, and Excel may offer to repair the file. The skill gives three kinds of example. One is an unclosed quote in a number format:

```
'0.00 "USD'
```

Another is a defined name that starts with `=`. The third is a table whose headers are duplicated or empty. Each of these passes through an openpyxl save unchanged, so it has to be written correctly in the first place.